`cut -d= -f2 | tr -d : | tr A-F a-f` is the pipeline that ends every certificate authority (CA) fingerprint command for Claude Enterprise MCP tunnels, whether for Helm, Docker Compose or your own server certificate. It receives the output of `openssl x509 -noout -fingerprint -sha256`. The `cut` stage drops the label, the first `tr` removes the colons, and the second lowercases the hex digits. The Docker Compose command (release 3.0.0 or later) shows it in place:

```bash
sudo cat data/ca.crt | openssl x509 -noout -fingerprint -sha256 | cut -d= -f2 | tr -d : | tr A-F a-f
```